Sandbox timing on a self-hosted Claude Managed Agents server is a choice between a quick first tool call and avoiding unneeded sandboxes. If many sessions never make a tool call that needs a sandbox, the `tool_call` value fits: a worker waits for the first such call, and sessions without one use none. If the first tool call should wait as little as possible, keep the default `immediate`, which lets a worker begin at session creation. Both are values of `scheduler.sandbox_claim` (`CMA_SCHEDULER__SANDBOX_CLAIM`).